# Planning memo: moving an invoice extraction service from Claude Opus 4.6 to Claude Opus 5.6

**Current shape.** The service has a nightly batch job that returns structured outputs. It also has an interactive reviewer that calls the Messages API through LiteLLM, uses the MCP (Model Context Protocol) connector, and relies on compaction in long sessions. The target model is `claude-opus-5-6`.

**Batch job**

- Each batch request gets a ceiling of 128,000 output tokens. The step applies from Claude Opus 5.5, 5, 4.8, 4.7, 4.6, Claude Sonnet 5.5, and Claude Sonnet 5.
- The invoice schema uses `nullable`, a nonstandard keyword. It comes out, along with any similar keyword in output schemas or strict tools.
- The job gains a code path for output that fails the schema.
- Replacing `output_format` with `output_config.format` is a step for code from Claude Opus 4.5 or 4.1, so it is outside this plan.

**Interactive reviewer**

- MCP tool lists are pinned, which is a beta feature.
- Any MCP server that the API rejects is renamed.
- Because requests pass through LiteLLM, the reviewer must show progress and avoid timeouts. Streaming summaries or a client that waits for text would call for the same work.
- Compaction gets room for long summaries, a step that holds for any starting model.

**Reuse by other teams.** The `nullable`, schema failure, MCP, and progress items apply equally to code from Claude Opus 5.5, 5, 4.8, 4.7, 4.6, 4.5, 4.1, Claude Sonnet 5.5, or Claude Sonnet 5. This memo covers only these areas, and a Claude Opus 4.6 migration has further steps for thinking, sampling parameters, and forced tool use.